**Is the proxy address supposed to go in `base_url`?**

*Confused beginner. I have a test server URL and a proxy URL, and `Anthropic()` seems to have one URL argument.*

Those are two separate settings in the Anthropic Python SDK, and you can use both at once. `base_url` holds the address of the server you want to reach. The proxy belongs on the HTTP client: build a `DefaultHttpxClient` with `proxy` and pass it as `http_client`. Both classes come from `anthropic`:

```python
from anthropic import Anthropic, DefaultHttpxClient

client = Anthropic(
    base_url="http://my.test.server.example.com:8083",
    http_client=DefaultHttpxClient(
        proxy="http://my.test.proxy.example.com",
    ),
)
```

To keep the server address out of your code, drop the `base_url` argument and set the `ANTHROPIC_BASE_URL` environment variable instead.